**Q: If the Feature Factory's MCP server was dead for 35 sessions, I assume those sessions were wasted?**

They weren't. The Feature Factory is the development system that Twilio's Michael Carpenter built with Claude Code, and its MCP server wrapped Twilio's APIs as tools. During the 35 sessions when that server was silently broken, Carpenter said, he and Claude Code built 8 validated use cases, documented 31 architectural decisions, created 7 specialized subagents and published an npm package, all without the tools.

He told Anthropic the lesson was that Claude Code "isn't a tool executor, but more of a cognitive amplifier," with the real value in the thinking, architecture and pattern recognition. He still credited the tools: once they worked, deep validation caught bugs that manual testing never would have found.